**"Change too large to evaluate" on the Claude Approvals check**

**Change too large to evaluate** is a title on the **Claude Approvals** check. It appears under an enforced policy when a pull request has too many changed files for Approvals to list, and GitHub shows the check as **Action required**. Split the pull request to clear it. Approvals can still evaluate pull requests with thousands of changed files, but a classifier, whose result a policy condition reads, can then return `incomplete`. Splitting the pull request also gets an answer from the classifier.